**Q: What actually happens, in order, when I run `agentpolicy stop` in the claude-quickstarts openshell-policy setup?**

The record comes first. The stop is written to the agentpolicy ledger, and from then on the dispatcher's hook refuses every session it covers, while the reviewer, the service that rules on agents' proposed network rules, decides nothing for them. Next, each covered OpenShell sandbox that is running has its network rules replaced with none and is stopped, which ends the worker and every tool it runs. Each covered session is also sent `user.interrupt` so that its turn ends. In the reference's own testing, the network rules took about eight seconds to take effect.